**Q: I know CEL well. How do I attach my own expression to a Claude Tag domain entry with the API? I see the field in responses.**

You can't. `match.condition` holds an extra condition on the request in Common Expression Language (CEL), but the Claude Tag API (beta, Claude Enterprise organizations only) only reports it and can't set it. It is `null` when the entry has none. This has two consequences. An entry that does have a condition is read-only, so updating or deleting it returns `400` with `domain_read_only`. And when you read an editable entry and send it back as an update, strip `condition` out of `match` and send only `match` and `action`, without response fields such as `id`, `bundle_id`, or `created_at`.